Setting `max_content_tokens` on the web fetch tool in a Claude API request puts a ceiling on how much of a fetched page is placed in the context. Content beyond the ceiling is truncated, which keeps token usage under control with large documents. Two caveats apply. The ceiling is approximate, so the input tokens actually used can differ by a small amount. It also covers text only and has no effect on binary content such as PDFs.

```json
{
  "type": "web_fetch_20250910",
  "name": "web_fetch",
  "max_content_tokens": 100000
}
```